A developer helping a family restaurant reads through a HubSpot scheduling request and assumes that the field for the destination should simply say "Instagram." That value would be wrong. According to the social-content-engine skill in Anthropic's Small Business plugin, the `channelId` of a HubSpot social post is the HubSpot Social account ID, not the name of the platform. To find it, Claude retrieves the connected accounts:

```
GET /marketing/v3/social/channels
```

It then matches the account by `type`, with the values `INSTAGRAM`, `FACEBOOK`, `TWITTER` and `LINKEDIN`, and uses that account's `id` field. For the restaurant's Instagram post, this means finding the entry whose `type` is `INSTAGRAM` and placing its `id` in `channelId` when calling `POST /marketing/v3/social/posts`.